Marta analyses soil samples at a field station where the internet connection is slow and drops often. She uses scripts written with Claude Code, and before adding a plugin to manage her longer sessions she wants to know whether it calls out to some outside service that would be one more thing to fail.

The Claude marketplace listing for the Long Session plugin answers in four words: "Local Python, no network." The plugin runs as Python on her own machine and does not use the network. That description covers the plugin itself, whose work is telling Claude to write a handoff when the context passes a token threshold, checking CLAUDE.md and skill files against size budgets, and adding a measured git and handoff board when a session starts. For Marta, the plugin adds no network dependency of its own.